**Is streaming just a cosmetic effect? If Claude still has to write the whole answer, I can't see what a support customer gains.**

The customer gains an earlier start. With streaming, the answer reaches the user progressively, so reading can begin while Claude is still generating the rest. Without it, the user sees nothing until the entire response is finished.

What streaming reduces is the perceived response time, meaning how long the wait feels to the person in the chat. In a Claude customer support chatbot, this matters when responses are potentially lengthy. Picture an insurance bot that explains several coverage types in one reply: the opening lines appear while the later ones are still being produced. For responses like that, streaming can improve user engagement and satisfaction.